Claude Sonnet 5.6 has a placement hazard with mid-conversation `role: "system"` messages, which are operator instructions appended to `messages[]` in the Claude API. If one directly follows a question asking only for the result of a calculation, such as a prompt ending in "Number only", Claude Sonnet 5.6 can skip thinking and give a wrong answer. For that kind of question, move the text into the user message and position it before the question.